**Claude asks for several tools at once, but my agent is no faster**

*Question:* I can see Claude requesting three independent lookups in one response. I assumed the speedup was automatic, yet my timings haven't moved. My code runs them in a for loop. What did I miss?

**Answer:** The loop is the problem. Parallel tool use on the Claude API means the model calls several independent tools in one response, but your application still executes them. The latency saving appears only when two things hold:

1. Your code runs those calls concurrently rather than one after another.
2. It returns every result together in a single user message, with the results placed before any text.

Launch the three lookups together, wait for them all, and send one user message that opens with the three results.